**Limits for dynamically generated skills**

*A server sent a skill entry with `"resources": "dynamic"`. No file list, no sizes. Does that mean the size limit doesn't apply?*

The total-size limit still applies, measured differently. In SEP-2640, the MCP Skills Extension proposal (created 2026-04-23, status Final), `"dynamic"` marks a skill whose content is generated so that stable digests can't be published, and its entry offers nothing to count in advance. Hosts MAY decline to load such skills altogether. A host that chooses to load one applies the 16 MiB (16,777,216 bytes) total-size limit to the content it actually retrieves, and it MAY stop loading the skill once that limit is reached.